# Reading the console: when `[workflow]` lines appear, and when they do not

Anthropic's Python orchestration mode example prints a line to stderr whenever its Workflow tool launches parallel subagents, which makes the agent's choices visible. The example uses `claude-opus-5-6`, and its entry point drives two turns on a single agent:

```python
agent = ModeAgent(MODEL)
print(agent.turn(task))
agent.set_mode(False)
print(agent.turn("Briefly summarize what you found above, no fan-out needed."))
```

**During the first turn**, orchestration mode is on, since `mode_on` defaults to `True`. For a substantive task such as a code review, the model is expected to begin with a handful of bash commands that scout the problem. It then dispatches Workflow on its own initiative, and these two statements fire in order:

```python
print(f"[workflow] fanning out {len(subtasks)} agents", file=sys.stderr)
print(f"[workflow] verifying {len(results)} results", file=sys.stderr)
```

The text that reaches stdout afterward is the model's synthesis of the subagent reports.

**If the first turn shows no `[workflow]` line**, look at the task. An active mode does not mean that every message fans out. The mode reminder, a mid-conversation system message, instructs the model to answer trivial or conversational requests solo, so silence after such a request is the intended behavior.

**During the second turn**, the mode is off. The exit notice travels with that user message, and the Workflow tool is back to per-request opt-in. The prompt asks only for a short recap of the earlier findings, which remain in the same agent's message history.

The log lines do not signal any containment. The example is deliberately small, and its bash tool runs the model's commands on your machine unsandboxed. Add sandboxing before taking it beyond local experimentation.